Nobody on a weather-alert service's team edits the cluster without a robot watching: Argo CD continuously syncs it from a repository. The team now has to run a series of manual `kubectl` and `helm` commands to migrate its self-hosted Claude Managed Agents sandboxes on Google Kubernetes Engine (GKE), and wonders whether the robot can stay awake.

It can't. Turning off automated sync, whether Argo CD's or another tool's, is a requirement for the move from the Agent Sandbox add-on's `v1alpha1` API to `v1beta1`. The move changes things that a sync source may describe: `gke.sandboxAPIVersion` is removed from `cma-values.yaml` if it was set, the warm pools are deleted, and the sandbox chart is upgraded.

Finishing the last command isn't the signal to switch sync back on. It stays off until its source matches the changes, so the team updates the repository first.